**When do the normal connector steps still work with an internal login server?**

They apply in one of three situations. On a Claude Enterprise MCP tunnel, the OAuth authorization server must have a route and split metadata, and `authorization_servers` must list that route's hostname. A routed server lacking split metadata calls for the **Tunnel OAuth configuration** instead. An unrouted one means setting up OAuth sign-in instead. This three-way check is for authorization servers that need a tunnel route: those inside your network and those whose source-IP allowlist blocks Anthropic.